An engineer recorded a walkthrough of his team's new feature in several attempts. The takes are full of pauses and "um"s, he restarted twice, and he cannot remember where he explained the one key step. Cardboard, the AI video editor plugin for Claude, addresses each of these problems according to its marketplace listing. It can remove pauses, filler words and bad takes, and it can find the exact moment someone said something, so he could ask for the point where he described that step. The listing also says Cardboard can drop in stock or archival B-roll, meaning supporting footage laid into the main recording, where it fits. He makes these requests by describing them in the chat.